For sample code on building with Zoom video on Windows, the GitHub repository to open is https://github.com/zoom/videosdk-windows-rawdata-sample. For Zoom's official Windows Video SDK documentation, the address is developers.zoom.us/docs/video-sdk/windows/. Both links are supplied by the `video-sdk/windows` skill, which the Zoom plugin for Claude includes as its coverage of the Zoom Video SDK on the Windows platform.